"I set up both halves, so why is nothing answering?" asks a developer at a custom T-shirt printer. The agent's configuration lists a tool called `lookup_order`, while the Python worker has a function registered as `get_order_status`.

Serving a custom tool (one that your code runs) from a self-hosted sandbox in Claude Managed Agents (beta) takes two steps, linked by the name:

1. Declare the tool on the agent by adding an entry with `"type": "custom"` to its `tools`.
2. Register the implementation with the worker, the process in your sandbox that answers calls.

The `name` in the declaration must match the tool that the worker registers. A worker answers only its registered tools, so a call to `lookup_order` goes unserved and the session pauses with a `requires_action` stop reason. Changing the declaration to `"name": "get_order_status"` aligns the two halves.